A QA engineer turned on automatic approvals, yet one of her agent's access requests is sitting in a queue, and she wonders whether the concern raised is minor enough to be waved through. In NVIDIA OpenShell there is no minor category. The OpenShell v0.1.2 policy advisor guide, copied into anthropics/claude-quickstarts, says the prover, the gateway's automated check, answers four formal questions about each proposed policy change:

- `link_local_reach`: reach to link-local ranges or known metadata hostnames.
- `l7_bypass_credentialed`: a binary the L7 proxy cannot inspect reaching a host with a credential in scope.
- `credential_reach_expansion`: new credentialed reach to a (host, port).
- `capability_expansion`: a new HTTP method where credentialed reach already existed.

Each "yes" is its own categorical finding with no severity grade, and any finding blocks auto-approval.